Before the marketing team at a furniture company adds anything to Claude, Priya, the operations manager, asks one question: has anyone confirmed who the developer is? The team has asked her about a plugin for following their Google search performance.

The plugin is Google Search Console by Markifact, and its Claude marketplace listing shows a field called "Developer tier" with the value Verified. The marketplace explains the term this way: "Verified plugins come from developers whose identity Anthropic has verified." The listing names Markifact as the maker, so the tier tells Priya that Anthropic has verified Markifact's identity as a developer. That statement concerns the developer's identity, which is the thing she asked about. She can confirm it by opening the listing and reading the developer tier, where a "Learn more" link accompanies the explanation.